An office manager named Helen has been opening supplier PDFs, selecting the text and pasting it into a chat with Claude, one file after another. With a dozen documents on her desktop, the routine has become tedious.

She can drop it by starting a task in Cowork, a workspace in Claude, from the Claude Desktop app. For a task begun that way, Claude reaches her local files through the app, so nothing has to be copied and pasted into the conversation. Two conditions come with this. The access runs through the app while it is open, so Helen keeps Claude Desktop running as the work proceeds. And although the documents sit on her computer, the files that Claude uses are processed on Anthropic's servers.